A SessionStart hook in the repository's `.claude/settings.json` can install dependencies for Claude Code cloud sessions outside a project's threads:

```json
{
  "hooks": {
    "SessionStart": [
      {
        "matcher": "startup|resume",
        "hooks": [
          {
            "type": "command",
            "command": "bash \"$CLAUDE_PROJECT_DIR\"/scripts/install_pkgs.sh"
          }
        ]
      }
    ]
  }
}
```

The `matcher` restricts the hook to the `startup` and `resume` events. `$CLAUDE_PROJECT_DIR` resolves to the repository root, so `scripts/install_pkgs.sh` is located whatever the session's working directory is. A project's cloud threads don't run hooks from this file, and neither does a multi-repository session in an Anthropic-hosted environment.